Anthropic Interviewer, the research survey tool on consumer products such as Claude Free, Pro, and Max, does not necessarily treat each study in isolation. Under the terms for sessions completed on or after September 29, 2026, when one person participates in more than one study, Anthropic may analyze that person's responses together to understand how perspectives change over time.